Nikhil expected a page's name to arrive as a simple string for his museum's exhibit list, but he got a list of objects. The notion-api skill in anthropics/claude-tag-plugins explains that most Notion text (block content, page and database titles, `rich_text` properties) is an array of rich-text objects. Each has a `type`, a same-named payload, optional `annotations`, `plain_text` and `href`:

```json
{
  "type": "text",
  "text": {"content": "Bold link", "link": {"url": "https://example.com"}},
  "annotations": {"bold": true, "italic": false, "strikethrough": false, "underline": false, "code": false, "color": "default"},
  "plain_text": "Bold link",
  "href": "https://example.com"
}
```

The types are `text` (the common case), `mention` (user, page, database, date or link-preview) and `equation`, such as `{"expression": "e=mc^2"}`. Colors are `default`, `gray`, `brown`, `orange`, `yellow`, `green`, `blue`, `purple`, `pink` and `red`, and each also comes with a `_background` suffix.